**Q: New to this. After Bolt has indexed our design system, how do I build with it, and does anything check the result?**

You select the design system in Bolt and prompt it to build something, such as a car configurator or a comparison page. The output follows your company's actual components, typography and spacing. The agent, which StackBlitz built on the Claude Agent SDK, then checks its own work in a review loop.

Dominic Elm, Founding Engineer at StackBlitz, described that loop in Anthropic's case study on Bolt: "You build something and then you check again: does this match what it's supposed to look like?" He compared the process to how a developer would verify output against a Figma file.